Kwame is a freelance developer whose client builds on Claude through a Claude Console account. The client saw a script from a larger company that inventories Plugin collections over the Claude API and asked Kwame to set up the same thing.

Before writing code, he should check what kind of organization the client has. That script uses the Plugins API, which includes List Plugin Marketplaces (`GET /v1/organizations/plugin_marketplaces`, the call that lists the marketplaces Plugins live in). The Plugins API is available to Claude Enterprise organizations only. Two groups are excluded: Claude Platform (Claude Console) organizations, and organizations with HIPAA readiness enabled.

His client's Claude Console organization is in the first group, so the script cannot be used for it. For a Claude Enterprise customer without HIPAA readiness, the call works with a credential such as an Admin API key holding the `read:plugins` scope.